List Workspaces is the Claude Platform endpoint that returns an organization's workspaces, and it omits the default workspace unless told otherwise. Pass `include_default=true` to have that workspace appear in the results. The omission doesn't mean the default workspace lacks an identifier. It has an ID with the usual `wrkspc_` prefix, in the same form as `wrkspc_01JwQvzr7rXLA5AGx3HKfFUJ`, and the Get Workspace endpoint accepts that ID.